**Claude Tag channel sessions stopped starting after setting `forceRemoteSettingsRefresh`**

*I added `forceRemoteSettingsRefresh` to our runner image, and now every Claude Tag channel session fails to start. What did I break?*

The key is the cause. It stops a session from starting when its fetch of server-managed settings fails, and Anthropic's API refuses that request from Claude Tag channel sessions. In Claude Code self-hosted environments (public beta on Team and Enterprise plans), leave `forceRemoteSettingsRefresh` out on runners in any environment that an Owner routes Claude Tag channels to.

Channel sessions still read the `managed-settings.json` in the runner image, so place their rules in that file. If you want the key for your other sessions, run them in a separate environment from the one that receives Claude Tag channels.